**A community plugin named in one report and masked in another**

The same community-tier Claude Code plugin can show its real name in one place and `third-party` in another. In the OpenTelemetry plugin loaded event, `plugin.name` is masked for the community marketplace tier until `OTEL_LOG_TOOL_DETAILS=1` is set. The place that names both official and community plugins, keeping the `third-party` label for all the rest, is the Claude Code Analytics API.